**Does the right way to authenticate to the Claude API change between my laptop and our production server, or is it one method for both?**

It changes. Claude Platform asks you to pick a credential according to where the code runs. When you are working on your own machine, sign in with the CLI, the `ant` command-line tool. When the code runs in CI, or on a server that has an identity provider, use Workload Identity Federation. The identity provider is the condition to check for your production server. If it has one, Workload Identity Federation is the fit. If neither CLI sign-in nor Workload Identity Federation works in some environment, that is the case for a Developer API key.